# An author's briefing: what to expect once an MCP SEP is queued

Your Specification Enhancement Proposal (SEP), a design document for a Model Context Protocol (MCP) change, has reached the `in-review` status. Much of what follows is handled by other people.

**When it will be heard.** Core Maintainer review happens only inside the release cycle's review window, which spans from 6 months before release to the soft freeze date. Watch for the agenda, which release managers post along with proposal links 2 weeks before every meeting. Your place in the queue depends first on roadmap alignment and then on the date your proposal became ready for review.

**What your sponsor does.** The sponsor is the Maintainer or Core Maintainer acting for the group that backs the SEP. This person reviews your text and asks for changes, takes it to the Core Maintainers, presents it with you, manages status and labels, tracks the implementation, and checks the artifacts needed for Final.

**Editing during the vote.** The voting record states which revision is being decided and who is eligible to vote. A material change while the vote is open sends the SEP back to review, and ballots for the previous revision no longer apply.

**How it can end.** Three later statuses are worth knowing:

- `final`: every artifact is complete and the PR is merged. The sponsor sets it.
- `superseded`: a newer SEP has taken its place. The sponsor sets this too.
- `withdrawn`: you have withdrawn the proposal. Either you or the sponsor can set it.